A request meant to leave without the API key still carries it if Python, Go, PHP or Ruby code for Claude API version `2026-10-21` only removes `X-Api-Key`. The key now sits in `Authorization`, which is the header to remove:

```text
Python  extra_headers={"Authorization": omit}
Go      option.WithHeaderDel("Authorization")
PHP     'extraHeaders' => ['Authorization' => null]
Ruby    extra_headers: {"authorization" => nil}
```

For an entire PHP client, use a middleware. One case is different: an authentication token uses that header as well, so a request that should send a token must keep it.